A spend cap review on Claude Enterprise should happen on a cadence and run in both directions. The admin looks at which members and groups are reaching their caps and also at which are underutilizing them. This makes it possible to pre-empt increase requests instead of reacting to them, and to make adjustments that better balance spend across the organization.